To outline the main blocks of a discounted cash flow (DCF) spreadsheet, Claude is told to draw 1.5pt thick borders around them. Each Sensitivity Analysis table counts as such a block, alongside the Valuation Summary, the Terminal Value section, the 5-Year Cash Flow Projection, the Projection Assumptions and the Key Inputs. The instruction comes from dcf-model, a skill for Excel equity valuation models published in Anthropic's financial-services repository.